Now that people can register for his scheduling service with their Claude account, Ahmed asks his team whether they can stop maintaining the old login page in the connector flow.

They should keep it. The Claude sign-in option for connectors, which is in beta, starts from the "How do you want to sign in?" dialog box, and Claude doesn't always show it. Whenever the dialog box is absent, people connect through the developer's login page as usual. That includes anyone using the Claude mobile apps, on any plan, and Enterprise plan users outside the connector's test page.

The login page is also used when the dialog box does appear. A person who selects "Use a different login" there, for another email, Google, or a work sign-in, is sent to Ahmed's usual login page.